**I'm building a `claude://code/new` link for the Claude iOS app. Can I just type my prompt with spaces and put `owner/name` in as-is?**

No, every parameter value in a `claude://` link to the Claude mobile apps (iOS and Android) must be URL-encoded. A space in the `q` prompt text becomes `%20`, and the slash between owner and name in `repo` becomes `%2F`:

```
claude://code/new?q=Fix%20the%20failing%20test&repo=anthropics%2Fclaude-code
```

Here `q` decodes to "Fix the failing test" and `repo` decodes to the GitHub repository `anthropics/claude-code`. Encode each value before you join it into the link. The link also needs an account with Claude Code access, or it won't work.